**Finding out who set up a project**

While tidying up, a workspace administrator at a nonprofit wants to email whoever started each Claude chat project. His script crashes on a few rows where no creator is listed.

The Claude API's Get Chat Project Usage endpoint (`GET /v1/organizations/analytics/apps/chat/projects`, Claude Enterprise plan, `read:analytics` key) supplies two relevant fields. `created_at` is the project's creation timestamp in RFC 3339 format. `created_by` is the user who created it, with `type` (always `user`), `id` and `email_address`.

```json
"created_at": "2019-12-27T18:11:19.117Z",
"created_by": {
  "id": "id",
  "email_address": "email_address",
  "type": "user"
}
```

Both fields are null if the project was deleted before attribution was recorded. `created_by` is also null if the creator's account no longer exists, so a row can have a timestamp and no creator. The script must check `created_by` for null before reading `email_address`.